Imagine a prompt that has Claude Sonnet 4.6 solve inventory word problems, with uneven results. Three changes are worth trying. Replace the numbered procedure with a broad request like "think thoroughly." Add several solved cases, each giving the problem, the method to apply, and the expected answer. Finally, have Claude verify its result against stated criteria before it finishes. These are the general-instruction, multishot-example, and self-check techniques for current Claude models (including Claude 4.6 and later and Claude Haiku 4.5). On Claude Opus 5, the self-check should be taken out, since it can add tokens and latency through over-verification.